**Which session messages trigger a sandbox start**

Posting events to a session that has no running sandbox prompts an attempt to start one, with a single exception: requests made up only of `user.interrupt` events. Sessions with an `s3_mount` or `s3_object` resource get a response without waiting, and that response is a success even when the sandbox fails to come up. Accepted messages are retained, and a client should not resend them. In Anthropic's beta API, this is the Send Events endpoint:

```
POST /anthropic/v1/sessions/{session_id}/events
```